**The `&&` chain for a Helm change to an MCP tunnel**

The Helm command chain for a Claude Enterprise MCP tunnel joins three commands with `&&`. The first upgrades the release from the edited `values.yaml`, the second watches the deployment's rollout, and the third lists the gateway pods.

```bash
helm upgrade mcp-tunnel \
  oci://us-docker.pkg.dev/anthropic-public-registry/charts/tunnel:<chart-version>@<chart-digest> \
  -n mcp-tunnel \
  -f values.yaml &&
  kubectl -n mcp-tunnel rollout status deployment/mcp-tunnel &&
  kubectl -n mcp-tunnel get pods -l app.kubernetes.io/component=gateway
```

Fill in the chart version and digest that you recorded. An install with another name uses it wherever `mcp-tunnel` appears.